**Q: I'm on Windows and about to delete a leftover Claude Code worktree by hand. It has a junction pointing at a shared assets folder. Anything to watch for?**

Yes, check your Git version first. Before you run `git worktree remove` on a Claude Code worktree that contains an NTFS junction, update to Git for Windows 2.54 or later. Older versions can also delete the files in the folder the junction points to, which in your case means the shared assets.

Once you're on 2.54 or later, remove the worktree:

```bash
git worktree remove <path>
```

If git refuses because the worktree is locked, run `git worktree unlock <path>` and then try the removal again. Manual removal comes up after `-p` runs and `--worktree --tmux` sessions, whose worktrees stay on disk.